Speed is the selling point of a code-completion plugin whose maker runs it with fast mode on Claude Platform. He has just arranged for a second model to handle declined requests, and he assumes that the second try will run exactly as fast as the first.

That assumption needs checking, because fallback and fast mode interact. Fallback is the takeover of a refused request by a fallback model, and Anthropic documents rules for which speed a fallback attempt runs at. What to set is documented for each way of falling back. Claude Platform offers server-side fallback, through the `fallbacks` request field, and client-side fallback, through SDK middleware. The plugin's maker should identify which way the plugin falls back, look up the fast mode settings for that way, and confirm the speed of the fallback attempt before promising response times.